**Linting and type-checking after Claude's edits in a large repository**

A team may want the right linter or type-checker to run for whichever directory Claude has just changed, whether the codebase is a monorepo with many packages or one large single tree. Checks of this kind can follow Claude's file edits automatically, with the tool matched to the directory. In Claude Code, the feature to use for running such per-directory checks after edits is hooks.